**I opened Claude Code's memory folder expecting one big file. What are all these markdown files?**

The auto memory directory holds a `MEMORY.md` index plus one topic file per memory:

```text
~/.claude/projects/<project>/memory/MEMORY.md
~/.claude/projects/<project>/memory/user_role.md
~/.claude/projects/<project>/memory/feedback_testing.md
```

`MEMORY.md` has one line per memory and is loaded at session start, up to the first 200 lines or 25KB, whichever comes first, while auto memory is on. Files such as `user_role.md` and `feedback_testing.md` each hold one memory, and Claude may create others. Throughout a session, Claude reads and writes files in this directory and uses `MEMORY.md` to keep track of what is stored where.